The `caller` field and container IDs answer different debugging questions in programmatic tool calling, the Claude API feature that lets Claude invoke tools from code in a code execution container. Inspect `caller` to confirm that a given tool call was programmatic. Monitor container IDs to make sure containers are being reused properly, which matters because reuse is what maintains state across related requests. The feature requires code execution tool version `code_execution_20260120` or later.